Tomás modeled Claude's replies in Rust with tidy structs containing only the fields he cared about. Comparing a reply with the copy his chatbot sent back on the next request, he noticed that parts had vanished along the way.

Reserializing through a narrower type drops whatever that type does not model. The Rust Model Context Protocol (MCP) client tutorial, which uses `claude-haiku-5-5` through the Messages API, avoids the loss by storing each turn's content blocks as raw `serde_json::Value`s:

```rust
#[derive(Serialize, Clone)]
struct Message {
    role: &'static str,
    content: Vec<Value>,
}
```

The model may think before it answers, so a reply can hold a thinking block with a `signature`. An assistant turn is fed straight back on the following request, and the blocks Claude sent must return unchanged, signature included. With `Vec<Value>`, Tomás passes the reply's blocks along untouched and nothing is stripped.